The fix for Claude Code's "Remote managed settings failed to load" warning depends on the cause that the message names in parentheses. For a network cause, check that the machine can reach `api.anthropic.com`. For an authentication cause, check the sign-in with `/status`. Either `/status` or `claude doctor` gives the full diagnostic for the failed load of server-managed settings.